**A download blocked inside a sandbox**

When an agent's command tries to fetch a file from a host that the operator never approved, the egress gateway of self-hosted Claude Managed Agents turns the request away. While the gateway is on, it is the sandbox's only path to the internet. The refusal arrives as a `403` error. To let the download through, add the exact hostname to the server's `egress.allowed_hostnames` list and apply the change.